A plant engineer at a machine shop has installed Claude for Manufacturing but never linked the shop's maintenance software to it. A lathe stops mid-shift, and she wonders whether asking for a diagnosis is pointless.

It is not. The `breakdown-diagnosis` skill in the Claude for Manufacturing plugin (in anthropics/claude-plugins-official) treats having no live CMMS connector as the default. A CMMS is the system that holds assets, maintenance history and preventive maintenance plans. Limble and other CMMS systems are added separately, through `custom-connector`, so running without one is the expected starting point.

The skill says of itself that it is the one most affected when no such connector is live. Without Limble or any other CMMS connector, it reads the maintenance export instead. The engineer can supply that export and still get a diagnosis of the lathe.